**Troubleshooting: a message thread request returns 404 `thread_not_found`**

*Applies to:* message threads in the Claude Messages API (beta header `message-threads-2026-08-12`), where the server holds a conversation briefly and each continue request sends new messages plus a `previous_message_id`.

**Symptom.** A request with `"thread": {"type": "continue", "previous_message_id": "<previous id>"}` fails with status 404 and the code `thread_not_found`.

**Meaning.** The API is no longer able to continue that thread. Threads are best-effort and short-lived. Whenever the API stores a response, it decides how long the thread stays, and no setting lets you choose that period. Assume expiry 5 minutes after the last stored response. The API sometimes picks a longer period, never above 1 hour, and the choice can vary between responses. A thread can also end before the 5 minutes are up.

**Why the previous response gave no warning.** Neither a create response nor a continue response reports whether that turn was stored. The following continue request is the first place where you learn it.

**Fix.** Replay the conversation:

1. Assemble every message from your own copy, including the new ones that just failed to go through.
2. Send them in a new request with `"thread": {"type": "create"}`, and include `system` and `tools` again.
3. Use the `id` of that new response as `previous_message_id` on the next turn.

**Prevention.** Expiry is outside your control, so prepare for it. Your application holds the authoritative record of the conversation: retain each message, and write the replay code when you first adopt threads. A countdown that predicts expiry is unnecessary. Attempt the continue request each time, and replay when `thread_not_found` comes back.